Delivery of a cease-and-desist letter stays in human hands under Anthropic's claude-for-legal repository: the user sends it, and only after approval. The tooling's job ends at the draft. That limit holds even when the `--send` flag is used, because the flag selects the mode for drafting an outgoing letter. The skill that works this way is `/ip-legal:cease-desist` in the ip-legal plugin, which names sending the letter as something it does not do.